# Memories as Terraform data: `anthropic_beta_bedrock_memory`

The Anthropic Terraform provider, installed from the address `anthropics/anthropic`, manages an Anthropic organization and its Claude Managed Agents resources as code. It is in public beta, and Anthropic notes that breaking changes may require updates to a configuration. One of its data sources is `anthropic_beta_bedrock_memory`, which represents a memory: a text document that sits at a path inside a memory store.

A configuration must name the store that holds the memory. That is the job of `memory_store_id`, a String of the form `memstore_...`, and it is the single required argument. The remaining four arguments are optional: `betas`, `find_one_by`, `memory_id` and `view`.

```hcl
data "anthropic_beta_bedrock_memory" "notes" {
  memory_store_id = "memstore_..."
  memory_id       = "mem_..."
}
```

Each memory has both an ID and a path, and the two behave differently.

The ID has the form `mem_...`. It is supplied through the optional String `memory_id` to say which memory to retrieve, and the data source also exposes it as the read-only `id`. Retrieving, updating and deleting a memory all work by passing this ID, and the ID does not change when the memory moves to another path.

The read-only `path` attribute gives the memory's hierarchical location within the store, for example `/projects/foo/notes.md`. Every path begins with `/` and may be up to 1,024 bytes long. No two memories in one store share a path, and paths are case-sensitive.